**`claude_file_*` activity types**

The Compliance API endpoint `GET /v1/compliance/activities` accepts several file-related values in `activity_types[]`. `claude_file_uploaded` and `claude_file_deleted` record a file being uploaded or deleted. `claude_file_viewed` means a user viewed a file in Claude.ai, and `claude_file_access_failed` means a user was denied access to one there. `claude_file_imported` means Claude downloaded a file, or part of one, from a connector. `claude_file_text_extracted` means text was extracted from a file that a user added and that had a Microsoft Purview sensitivity label.